Content, accuracy and expression are the three qualities that Claude evaluates in a student's response, and that response begins as handwriting. A student answers on paper and takes a photograph of the work, which is converted from image to text before Claude assesses it. This paper-to-photo-to-text sequence is how answers move through the Anytime Testing Machine, the practice assessment system built by the education nonprofit Pratham.